An application that streams Claude API responses and shows thinking has three things to confirm: which display option it uses, which beta header goes with that option, and how the option behaves in a stream. It should also find out whether its chosen model is among those that write progress updates, since this applies to certain models. All of these details fall under the thinking feature of Claude Platform.